**Q: First hardware project for me, and I just forked Anthropic's claude-desktop-buddy. How far can I reasonably change it? Do the maintainers give any ideas?**

They do, and the ideas range from a new enclosure to a near-total rewrite. The CONTRIBUTING.md of anthropics/claude-desktop-buddy, Anthropic's example desk pet firmware that connects to Claude over BLE (Bluetooth Low Energy), suggests four ways to customize a fork:

- Swap the M5Stick board for a Pi Pico W.
- Replace the ASCII pets with an e-ink panel.
- Put the device in a 3D-printed shell.
- Strip out everything but `ble_bridge.cpp` and the JSON parser.

If you change boards, note that the firmware as written depends on the M5StickCPlus library for its display, IMU and button drivers. The README says you need that board, or a fork that swaps those drivers for your own pin layout.